# Design Note: How MCP Configuration Evolved in Early Claude Code

MCP (Model Context Protocol) servers are configured in Claude Code at a scope, and the meaning of one scope name changed during the 0.2 series.

## Scope names

Version 0.2.49 renamed the two existing scopes: what had been "project" became "local", and what had been "global" became "user". Version 0.2.50 then reused the freed word for something new. Its "project" scope allowed MCP servers to be added to `.mcp.json` files and committed to the repository. Both releases are dated April 2, 2025. A note written before 0.2.49 that says "project scope" therefore means the scope that was renamed "local", not the committed `.mcp.json` scope.

## One-off servers

Some servers are needed only once. Version 0.2.75 (April 21, 2025) addressed this with a flag that pointed at a configuration file:

```bash
claude --mcp-config <path-to-file>
```

That release was otherwise about getting material into the prompt: it let users @-mention files to add them directly to context, and drag in or copy and paste image files.

## Transport

Support for the SSE (server-sent events) transport arrived in version 0.2.54 (April 2, 2025). Custom headers came five weeks later, when 0.2.106 (May 9, 2025) let SSE server configs specify them.

## Setup interface

An interactive wizard, started with `claude mcp add`, had offered step-by-step setup since version 0.2.32 (April 2, 2025). Version 0.2.108 (May 13, 2025) deprecated the wizard interface in favor of other MCP commands. The same 0.2.108 release introduced two environment variables unrelated to MCP, `BASH_DEFAULT_TIMEOUT_MS` and `BASH_MAX_TIMEOUT_MS`.